To have Anthropic store a pointer in place of a secret's value for a Claude Tag credential, type the id of the matching entry from your self-hosted Agent Proxy's secrets file. First confirm that **Use secret references from your self-hosted agent proxy** is selected on the custom connector form. A header value, for example, then takes the id in a dedicated column. An id saved this way is called a secret reference, and that column is labeled **Secret reference**.